Claude Code in the terminal, when used through a Claude Enterprise sign-in, and Claude Code in the Code tab of Claude Desktop are both eligible under Anthropic's Business Associate Agreement (BAA) in either of two ways. One is having the HIPAA configuration applied, which the Primary Owner does for Claude Code (local mode) and Cowork (local mode) as a step separate from enabling HIPAA. The other is having zero data retention (ZDR) enabled, an option for qualified accounts.